Task decomposition is a model routing pattern for Claude agents built on the Claude API. It splits a task into pieces and assigns each one to the cheapest model able to handle it. Planning and judgment tend to warrant a bigger model. Once the plan exists, execution is often mechanical enough for a Haiku model such as Haiku 4.5, and some steps are deterministic enough to need no model at all.